**Retiring a stored customer API key: what moves and what does not**

A platform can serve a customer in Claude by holding that customer's own API key. Linked billing, part of the Claude Platform OAuth beta (a prerelease service that can change and might not be suitable for production use), replaces the key with a connection between the customer's Claude organization and a user profile in the platform's organization.

The migration has three steps. The platform links the customer and records the resulting `connection_id`. It then stops sending the customer's key and makes the requests as its own operator service account, setting `bill_to: "user_profile"` in `billing_policy`. Last, it deletes the key that it had stored and informs the customer of the deletion.

One consequence concerns where the requests run. They now run in the platform's organization, under the platform's rate limits and data terms. Four arrangements on the customer's side stop applying to these requests: zero data retention, a business associate agreement (BAA), customer-managed encryption keys (CMEK), and an IP allowlist.

A second consequence concerns payment. Message Batches, Claude Managed Agents and billable code execution cannot bill a customer, so the platform bears their cost. If Anthropic has limited the platform's organization to billing customers, those three features are unavailable to it altogether.

The change is visible on the User profiles page of the Claude Console. Requests billed to the customer raise the **Requests** count on that customer's profile, while **Your spend**, the platform's own cost for the profile's requests, receives nothing from them.